# Lab exercise: counting failed tool calls in Python

**Goal.** Run a Python SDK tool runner (beta) on `claude-opus-5-6`, let tool failures reach the model as usual, and keep a tally of them.

**Background.** When a tool raises, the runner catches the exception and passes Claude a tool result with `is_error: true` holding the exception's type and message, without a stack trace. To observe those results before they are sent, call `runner.generate_tool_call_response()` inside the loop on messages whose `stop_reason` is `tool_use`. It returns a dict of the form `{"role": "user", "content": [...]}`.

**Solution.** Here `my_tool` is a tool defined earlier with `@beta_tool`.

```python
import json
import logging
import anthropic

logger = logging.getLogger(__name__)
client = anthropic.Anthropic()

runner = client.beta.messages.tool_runner(
    model="claude-opus-5-6",
    max_tokens=1024,
    tools=[my_tool],
    messages=[{"role": "user", "content": "Run my_tool with the query 'hello'."}],
)

failures = 0
for message in runner:
    tool_response = None
    if message.stop_reason == "tool_use":
        tool_response = runner.generate_tool_call_response()

    if tool_response is not None:
        for block in tool_response["content"]:
            if block.get("is_error"):
                failures += 1
                logger.error(f"Tool error: {json.dumps(block['content'])}")
```

The `is not None` test must come before iterating over `tool_response["content"]`, since turns without a tool call leave the variable as `None`.

**Variation 1.** Make the first failure fatal. Replace the two lines under `block.get("is_error")` with `raise RuntimeError(f"Tool failed: {json.dumps(block['content'])}")`, which ends the loop instead of leaving the error for Claude.

**Variation 2.** Inspect the traffic. Run `export ANTHROPIC_LOG=debug` before starting the script to turn on SDK logging with request and response detail, or use `info` for less verbose output. The variable also works in TypeScript and Java, but the Go, Ruby, C#, and PHP SDKs don't read it.